At lunchtime, a veterinary clinic's developer adds an `order_vaccine` tool to the clinic's internal MCP (Model Context Protocol) server. The front-desk agent, already mid-session, never uses it.

The agent runs on Claude Managed Agents (beta) in a self-hosted sandbox. There, an SDK worker acts as the MCP client and serves the server's tools as custom tools, which are tools your own code executes. These tools are declared ahead of time and are not discovered at runtime. The worker reads the list a single time, when it starts:

```python
await mcp_session.initialize()
listed = await mcp_session.list_tools()
mcp_tools = [async_mcp_tool(tool, mcp_session) for tool in listed.tools]
```

This Python code runs once, before `EnvironmentWorker` starts serving, and the worker has no means of adding tools to a running session. To make `order_vaccine` available, declare it on the agent or on an idle session, then restart the worker.